A business developer at a staffing software company wants to know which of her accounts are recruiting or in the press. Thirty match, yet her report gives details for only ten.

The Common Room plugin's watchlist skill works this way by design. It queries Organizations with a nested `"JobOpening"` group (`jobOpeningFirstSeen` in the window) or `"NewsItem"` group (`newsPublishedAt` in the window), sorted by lead score. It avoids `recentJobOpenings`, which carries full job descriptions, and avoids `recentNews` across many accounts, at about 5KB per account.

Only the top 10 accounts get detail queries: JobOpening or NewsItem with `organizationId` `eq` that account, limit 5, sorted descending by `firstSeenAt` or `publishedAt`. The rest are listed by name as "hiring in the window" or "in the news in the window", and Claude says how many weren't read in detail.